Quarterly, monthly and ongoing are the three rhythms suggested for keeping track of competitors in Anthropic's Marketing plugin. Each quarter brings a deep analysis that covers every research source; each month brings a scan for fresh announcements, new content and shifts in messaging; and alerts on brand mentions, press and job postings stay on continuously. This cadence is the recommendation of the competitive-brief skill.